**Avoiding another company's pipeline in the Small Business plugin**

Reporting the wrong company's pipeline is a failure that Anthropic's Small Business plugin guards against with a check that comes first. No CRM record may feed an answer until the skill has confirmed whose organization it is reading. On a mismatch between the CRM's company name and the business being served, the instruction is to halt and tell the owner. This comes from the plugin's `crm-of-record.md`, which points to Zoho's `getOrganization` as the call that supplies the company name.